Twenty Workspaces per page is the default size when a Claude API caller lists an organization's Workspaces with `GET /v1/organizations/workspaces`. A caller who wants smaller or larger pages can choose any size between 1 and 1000 inclusive, and 1000 is the ceiling for a single page. The List Workspaces query parameter that carries this number is `limit`, and sending it is optional.